**Q: Why are Claude Code routine tokens treated differently from other credentials when cleaning up a Managed Agents `limited` sandbox?**

Two rules set them apart in Claude Managed Agents (beta). A routine token is the token your code sends to a `/v1/claude_code/routines/` URL.

First, never test one. A valid request starts a run of the routine, so checking whether the token is live has a real effect.

Second, the trusted organizations list doesn't help. That list lets another organization's API keys and access tokens work in your sandboxes, but a routine token from a trusted organization still counts as another organization's key. Any sandbox call that triggers a routine in another organization, trusted or not, has to move out of the sandbox, for example to your own machine, CI or servers.